**I'm a school librarian, not a classroom teacher. Is the free Claude offer for educators open to me, and how long does it stay free?**

Yes, provided you work in a US K-12 school or district and get verified. Claude for Teachers is Anthropic's offering for K-12 educators, and librarians are on the eligible list along with classroom teachers, instructional coaches, specialists, interventionists, counselors, and other certificated staff.

It costs nothing through July 30, 2028. That end date is the same whether you sign up on your own as an individual educator or your school or district sets up an organization for everyone.